For a home-brewing calculator, a hobbyist wants Claude Haiku 4.5 to work through batch scaling, then print the working and the result under separate labels. The first attempt read only `.text` from whichever block came first.

Extended thinking, a legacy setting that gives Claude a token budget for reasoning before it answers, returns the two parts as different block types. With the Python SDK, the script loops over `response.content` and checks `block.type`: a `"thinking"` block is read through `block.thinking`, and a `"text"` block through `block.text`.

```python
client = anthropic.Anthropic()

prompt = "Scale my 20-litre stout recipe to 33 litres: 4.5 kg malt, 40 g hops."

response = client.messages.create(
    model="claude-haiku-4-5",
    max_tokens=16000,
    thinking={"type": "enabled", "budget_tokens": 10000},
    messages=[{"role": "user", "content": prompt}],
)

for block in response.content:
    match block.type:
        case "thinking":
            print(f"Working: {block.thinking}\n")
        case "text":
            print(f"Result: {block.text}")
```

The setting is deprecated, and Claude 4.7 and later models return a 400 error for it.